**Understanding the opposition before sparring with it**

A debater benefits from time to absorb the other side's strongest arguments before having to answer them. Going straight into a debate simulator built by Claude skips that step. The way to secure the time is to set the order of work in the request, telling Claude to hold the simulator until it has shown the research brief, its write-up of the opposing case.